With the Admin API, a Claude Platform organization manages its members, workspaces, invites and API keys programmatically instead of by hand in the Claude Console. It is available to Claude Console and Claude Enterprise organizations. Three uses are common: automating the onboarding and offboarding of people, managing who has access to which workspace, and auditing the organization's API keys. Each request needs one of the Admin API's accepted credentials, such as a Console Admin API key or an access token with the `org:admin` scope.